**The Description-Discernment loop in Teaching AI Fluency**

Claude Academy's course Teaching AI Fluency devotes its third lesson, which runs 30 minutes, to the Description-Discernment loop. The lesson is written for instructors. Its subject is how to teach students the moment-to-moment craft of building cognitive environments, meaning working settings in which humans and AI collaborate effectively.

The loop changes the unit of work with an AI. A command is a single prompt that asks for something and receives an answer. The Description-Discernment loop replaces commands with conversations, which are sustained exchanges in which the student and the AI build up shared context and understanding. That accumulated context is what forms the cognitive environment.

Three lenses help students look at such a collaboration:

| Lens | Question it asks |
|---|---|
| Product | What are we creating? |
| Process | How are we approaching it? |
| Performance | How are we interacting? |

Product, Process, and Performance are not three separate activities. They are different ways of viewing one collaborative process. A student who drafts an essay with an AI, for example, can look at the same conversation three times: once for the essay that is taking shape, once for the approach being used to write it, and once for the way the student and the AI are dealing with each other.

For the instructor, the course states the goal as a change in how students use AI. Teaching the Description-Discernment loop means helping them get past automation and reach genuine augmentation.